The briefing template in the `matter-briefing` skill, from the litigation-legal plugin of Anthropic's claude-for-legal repository, begins with a work-product header that differs by role according to the plugin config. Below the title line come six fields:

```markdown
**Status:** [status / stage]
**Risk:** [rating] ([severity] × [likelihood])
**Materiality:** [category]
**Outside counsel:** [firm — lead]
**Last updated:** [date] [flag ⚠️ STALE if >30d]
**Conflicts:** [status — flag ⚠️ if `pending` or `not-run`]
```

The conflicts line carries a warning flag whenever its status is `pending` or `not-run`.